**Questions and answers: what Claude Code 2.1.332 holds back or stops**

*Where do PgUp and Home go on a destructive question?*
They go to No. The changelog's example of such a question is `/clear` from an agent's view.

*Which option does a `/feedback` draft open on?*
In the terminal, a draft opens on "Not now". Below it are separate rows, one to send the report alone and one to send it with the transcript.

*Is the environment key visible during self-hosted runner setup?*
On macOS and Linux, `claude self-hosted-runner setup` run with no arguments hides the key as it is pasted. It asks for the key in the terminal before Claude starts.

*Does telemetry include text sent through message tools?*
In OpenTelemetry data, `tool_input` shows only the length of text sent through SendUserMessage or Cowork's message tool. That limit applies unless response logging is on, which is set with `OTEL_LOG_ASSISTANT_RESPONSES=1`.

*What makes tap-mode voice dictation stop, apart from its time limits?*
Sending the prompt stops it. Four other events stop it with an explanation: editing the prompt, a panel covering the prompt, losing the connection, and losing a separate recorder program.

*Are these additions or changes?*
The 2.1.332 changelog lists all of them under "Changed", so each one replaces an earlier behavior of an existing feature.